Advisor models in Claude's advisor tool (beta) are higher-intelligence models that read the conversation and give a plan or course correction to the executor, the model doing the task. In general an advisor has to clear two bars: it must be at least as capable as the executor, and at least as capable as Claude Sonnet 4.6. That rule is only a general guide. Each executor has its own exact list of accepted advisors, and a pair outside that list gets a `400 invalid_request_error`.